At a company that sells a menu-translation tool, staff also run Claude for internal release notes and test scripts. Before tagging customers' traffic, the lead developer asks where the customer records should live and whether the staff's jobs need one too.

The records are user profiles, and they are created in the organization that serves end customers, here the one handling restaurant requests. The company's own usage needs no user profile. Whether that usage needs an organization of its own is a question for the Anthropic account team or, for a company without one, Anthropic support.

The answer shifts if the tool reaches Claude through a cloud platform. That platform determines which organization holds the user profiles and how their IDs are sent, so the developer should read Anthropic's guidance on using user profiles on a cloud platform before creating the first one.